The Claude Agent SDK from Anthropic has hooks and permission layers, and these let developers enforce policy on every tool call an agent makes. This claim comes from "Claude on Google Cloud: Monitoring and Securing Agents at Scale", an on-demand technical webinar by Anthropic and Google Cloud that covers how the two features are used for this purpose when Claude agents run in production.